**Fine-grained streaming stopped after a computer use migration**

Two symptoms can follow a move to `computer_toolset_20260801` in a Claude API integration that relied on fine-grained tool streaming. A 400 error appears if the request still carries the `fine-grained-tool-streaming-2025-05-14` beta header alongside the toolset. A silent loss of fine-grained streaming occurs if the header was deleted and nothing took its place. Both are solved by dropping the header and opting in tool by tool: on every user-defined tool that needs the feature, set `eager_input_streaming: true`.